**Choosing how to report a bad MCP tool call**

A Model Context Protocol (MCP) server on version 2026-07-28 reports a faulty tool call in one of two ways. If the tool arguments are invalid, it reports a tool execution error and sets `isError` to true. If the tool name is unknown (`"Unknown tool: invalid_tool_name"`), or the request fails the `CallToolRequest` schema (`"Invalid params for tools/call: 'arguments' must be an object"`), it returns JSON-RPC error code `-32602`, which the schema calls `InvalidParamsError`.